To organize tasks into lists and keep a daily plan, Claude needs to both read and change them. It can read a day's plan, write one or edit it. It can also read the user's lists with their notes, start a list, give a list a new name or alter a list's note. Claude gains these abilities when the user connects Taskaid, a personal workspace for tasks and day planning found in the Claude marketplace.